The owner of a small candle shop needs product photos and a few short clips for social media, and he is tired of submitting a job on a website, refreshing the page until it finishes, and then downloading the file by hand. The QuickDesign CLI (`@quickdesign/cli`) folds those steps together: according to its README, one command starts the generation job, polls it, and saves the result to disk.

For still images it offers Nano Banana and GPT Image. For video it offers Sora 2, Kling and Seedance 2.0, including reference-to-video, where supplied images guide the clip, and UGC. An image run that waits for the result and writes it to a file looks like this:

```bash
quickdesign image generate \
  --prompt "studio photo of a candle on white background" \
  --model nano-banana-2 --wait -o ./candle.jpg
```